Samira manages shared Claude Code permission rules for her infrastructure team. She wants to remove the step where Claude looks up MCP (Model Context Protocol) tools on demand, and she prefers to do it in the permissions she already maintains.

That lookup is done by the `ToolSearch` tool, and she can deny it specifically:

```json
{
  "permissions": {
    "deny": ["ToolSearch"]
  }
}
```

Leaving `ToolSearch` out of the `--tools` flag has the same result. Either way, Claude Code loads MCP tools upfront instead of deferring them.

One leftover matters because her team sends traffic through an LLM gateway. Even with `ToolSearch` denied or omitted, a request can still carry a placeholder `defer_loading` entry, and a gateway may reject it. If requests fail after her change, that placeholder is a thing to check.